Three things come out of the book-closing stage of Anthropic's small-business tax chain: reconciled year-to-date net income, reconciled payment detail for vendors and contractors, and a list of unresolved items. The period covered depends on the mode. `1099` mode takes in the whole tax year, while `quarterly` mode covers the year to date through the last completed quarter. The work is done by month-end-prep, run as Step 1 of the tax-prep skill in the small-business plugin.